**Claude Tag reads our help channel fine but hasn't filed a ticket from any thread. What's the requirement?**

Look at how the ticketing tool is connected. Claude Tag can turn a thread into a ticket provided the ticketing tool is connected to that particular channel and the connection has write access. Both conditions matter: the tool must be connected to this channel, and the access must allow writing. With that in place, Claude files the request under its own name and assigns it to the owner. When you search the queue, expect the ticket to show Claude as the filer and the owner as the assignee.